`countTokens` lives under `client.messages` in the Claude API TypeScript SDK. The usual call passes three fields: `model`, here `claude-opus-5-6`, the `messages` array, and the `system` prompt. The method is awaited, and the number of input tokens is read from the `input_tokens` property of the returned object.

```typescript
const countResponse = await client.messages.countTokens({
  model: "claude-opus-5-6",
  messages: messages,
  system: system,
});

const inputTokens = countResponse.input_tokens;
```